A genealogy site emails its operators once all of its Claude message batches (grouped transcription requests) have been listed. The Java code guesses the finish with a timer and cannot tell success from failure.

Asynchronous auto-pagination in the Anthropic Java SDK reports both. Give `subscribe` an `AsyncStreamResponse.Handler<>`: `onNext` gets each batch, and `onComplete` gets an `Optional<Throwable>` that is present on error.

```java
CompletableFuture<BatchListPageAsync> pageFuture =
    client.async().messages().batches().list();

pageFuture.thenAccept(page -> page.autoPager().subscribe(new AsyncStreamResponse.Handler<>() {
    @Override
    public void onNext(MessageBatch batch) {
        IO.println(batch);
    }

    @Override
    public void onComplete(Optional<Throwable> error) {
        IO.println(error.isPresent() ? "Listing failed" : "Listing finished");
    }
}));
```

Futures offer a second route, where a non-null `error` signals failure:

```java
pageFuture.thenAccept(page -> page.autoPager()
    .subscribe(batch -> {
        IO.println(batch);
    })
    .onCompleteFuture()
    .whenComplete((unused, error) -> {
        IO.println(error != null ? "Listing failed" : "Listing finished");
    }));
```

`IO.println` is JDK 25 style; older JDKs use `System.out.println`.